An IT administrator maintains a managed list that describes her company's environment to auto mode. She wrote only her own entries, and she wants to know whether staff on Claude Desktop still get the built-in ones.

Since Claude Code 2.1.326, they do not, if her list leaves out `"$defaults"`. A managed `autoMode.environment` list without that entry replaces every built-in entry, and the release extended that behavior to Claude Desktop and to apps built on the Agent SDK.

She has two ways to handle this. She can add `"$defaults"` to the `autoMode.environment` list alongside her own entries, or she can copy the sensitive-target entries into it. Doing neither leaves Claude Desktop and Agent SDK apps with only what her list contains.